A language practice app shows a label with the model that is replying. After one switch to a backup model, the developer pins the label to that model for the rest of the session, and now and then it is wrong.

Server-side fallback on the Claude API (beta, header `server-side-fallback-2026-07-01`) has sticky routing, which directs a conversation's later requests that set `fallbacks` to the fallback model that answered. This is best effort. The requested model can run again at any time, so the app must handle a reply from either and set the label per response.

For streamed replies, sticky routing takes effect before the stream opens, so `message_start` already names the fallback model. If a refusal happens partway through a stream, read the model from the last `fallback` block's `to.model` or from the `fallback_message` entry in the final `message_delta`.